**Memo to a new teammate: joining remote sessions to chats and projects**

You will be working on the part of our Compliance API pipeline that relates remote sessions to other records. Remote sessions come from `GET /v1/compliance/apps/sessions/remote`, which is open to Claude Enterprise organizations only, with coverage of some products in beta. Here is what to know before changing the code.

Begin with `product_surface`, which names the product that created the session. You will see `cowork_remote`, `claude_tag`, and `claude_projects` (the new projects experience). The field may be `null`, and more surfaces will ship, so store whatever arrives. Do the same for `status`, and skip fields that the handler does not know.

For projects, join on `claude_project_id`. Expect `claude_proj_` IDs for claude.ai projects and `chan_` IDs in the new projects experience. Avoid labeling a `null` as "never in a project": a session that outlives its deleted project in the new projects experience can also show `null`.

For chats, expect overlap. A chat in the unified Claude experience is retrieved through the chat endpoints (Get chat messages), and that covers the part that ran in the cloud. The sessions in which the chat continued show up a second time in the remote list as `cowork_remote`.

Please do not remove either record as a duplicate. Each can carry content that the other misses. One concrete case: attached files and long pasted text are absent from the remote session's user messages, which usually give no indication of them, while the chat's `files` field lists them. Anyone who asks what a user attached needs the chat record.